Some product descriptions on a vintage-furniture marketplace have started coming back blank. The requests succeed, usage is charged, and yet there is nothing to display. The Go service was recently pointed at Claude Sonnet 5.6 and still uses a tight length cap chosen for two-sentence blurbs.

On Claude Sonnet 5.6, thinking (the reasoning the model does before answering) can't be turned off. It is billed as output and counts toward `max_tokens`, which is `MaxTokens` in the Go and C# SDKs and `maxTokens` in Java and PHP. If the reasoning uses up the cap, the response ends with `stop_reason: "max_tokens"` before any text is written.

The service should check the stop reason on every response rather than assume text is present. For code that previously ran without thinking, the developer starts at `low` effort and raises the cap by the amount suited to the use case, for example about 16,000 for coding, agents and documents.